**Q: I just finished the "Knowledge" lesson in Claude Academy's AI Capabilities and Limitations course, and I've got a meeting in ten minutes. Can I squeeze in whatever comes next, and how far along will that put me?**

You have time. The lesson after "Knowledge" is "Try It Out: Knowledge", and it is listed at 5 minutes. It is lesson 7 of the 13 in "AI Capabilities and Limitations", so finishing it leaves six lessons to go. "Try It Out: Knowledge" closes the course's Knowledge section, and the lesson waiting for you after the meeting is "Working Memory".